**Q: I want a weekly audit for Claude Platform on AWS: who has access, which API keys exist, rate limits, plus spend from `cost_report`. Doable with the Admin API?**

Mostly not. Claude Platform on AWS doesn't offer the Admin API endpoints for members, workspace members, invites, API keys or rate-limit reports, which rules out the first three items. Both legacy reports are missing as well: `GET /v1/organizations/usage_report/messages` and `GET /v1/organizations/cost_report`. The spend section is still possible through the beta usage and cost analytics endpoints, `GET /v1/organizations/analytics/usage` and `GET /v1/organizations/analytics/cost`, called through Amazon's gateway with AWS-signed requests. Their `starting_at` must fall on or after 2026-01-01 and within the last 456 days, and each request covers only the workspaces in its endpoint's region.